Tomasz is the only IT person at a logistics company, and he has been copying policy text into chat replies and opening tickets by hand. He wants an assistant in the help channel that can read the policies and hand work to the queue, and he wants to know what to prepare.

For Claude Tag in an IT help channel, the setup has two parts. First, Tomasz connects the IT knowledge base and the ticket queue to the channel, so Claude can answer from the policies and file tickets for the owner. Filing needs the ticketing tool connected with write access. Second, he gives Claude Tag the job as a standing responsibility, meaning an ongoing duty in the channel. With proactive replies also turned on, Claude responds to each new request in its thread without being tagged.